Chloe is a student building her final-year project with Claude Code in VS Code, usually in auto mode. Claude sometimes alters files by running shell commands, and at the end of a session she wants those files to appear with the other changes she looks over.

Claude Code 2.1.348 added this to the VS Code view called Review Session Changes. The view now includes files that Claude changes with Bash commands in auto or bypass permissions mode.

One condition limits it: the addition works in Git repositories only. Chloe's project is a Git repository and she uses auto mode, so a file that Claude rewrote through a Bash command shows up in Review Session Changes. A scratch folder of hers that isn't under Git is not covered.